A clinical reviewer tries a new authorization tool for the first time, and it stops before asking for a single document, showing a message about something missing. He wants to know whether it is broken.

This is the startup check of the `prior-auth-review-skill` from Anthropic's anthropics/healthcare repository. Before anything else, the skill tells Claude to confirm that the CMS Coverage, ICD-10 and NPI MCP connectors are configured. If any is absent, it displays this error and exits:

> "Missing required MCP connectors: [list missing connectors]. This skill requires all three healthcare MCP connectors to function. Please configure the missing connectors and try again. See README Prerequisites for setup instructions."

The bracket is filled with the names of the missing connectors, which tells him what to set up. When all three are available, the skill proceeds silently to the next step.